**Connect tokens and setup tokens compared**

Connect tokens and setup tokens are the two credentials of a Claude Enterprise MCP tunnel. A connect token allows any tunnel client that connects with it to receive any request for the tunnel. A setup token gives its holder the power to add or revoke a certificate authority (CA) on the tunnel. claude.ai displays each token a single time, so the Owner copies it at creation and delivers it to the engineer through the organization's secrets manager.